**Sharing capabilities for custom roles on Claude Enterprise**

Share skills and plugins with org members and Share skills and plugins with groups are two capabilities on each role's Capabilities tab in Organization settings > Roles. A Claude Enterprise member with custom roles needs the first one to share skills and plugins with people. Sharing with groups takes both. These capabilities apply in addition to the organization's switches under Policy, Skill sharing and Share with groups, and a role can't grant a capability that is off for the organization.